An accounting firm's records tool files each Claude conversation under the office app where it happened. The developer searched the cloud sessions for Excel on the web and found nothing, and a few records carry a label with no app name.

In the Compliance API for Claude Enterprise organizations, these add-ins belong to the local session endpoints, `/v1/compliance/apps/sessions/local`. Claude for Microsoft 365 sessions appear there from both desktop and web apps. The `product_surface` field names the app:

```text
office_agents/excel
office_agents/powerpoint
office_agents/word
office_agents/outlook
office_agents/google_docs
office_agents/google_sheets
office_agents/google_slides
```

The first four come from Claude for Microsoft 365, where coverage is stable. The last three come from the Claude add-ins for Google Docs, Sheets and Slides, where coverage is in beta.

A plain `office_agents` value doesn't identify the app and may come from either product group, so the tool should file it as unspecified.